**I run a mid-sized practice and keep hearing that AI is now a competitive issue for lawyers. What is Anthropic's actual argument for that?**

Anthropic made the case in its May 15, 2026 article, "Deploying Claude across the legal industry." It argued that legal work was getting more demanding in two ways: matters were more complex, and clients expected faster turnaround times. On the question of who was ahead, Anthropic wrote: "The firms and legal departments pulling ahead are the ones embedding agentic AI into how their lawyers actually practice." The emphasis falls on building agentic AI into the everyday practice of lawyers. This is Anthropic's own view, stated in an article that introduced its deployment guide for the legal industry.